**Onboarding letter: your first calls to Claude Sonnet 5.6**

Welcome to the team. Our services are leaving Claude Sonnet 4.5 for Claude Sonnet 5.6 on the Messages API, and this Python snippet is the template to start from:

```python
client = anthropic.Anthropic()

response = client.messages.create(
    model="claude-sonnet-5-6",
    max_tokens=4096,
    messages=[
        {"role": "user", "content": "Compare queues and direct calls between services"}
    ],
    output_config={"effort": "medium"},
)

print(f"Stop reason: {response.stop_reason}")
for block in response.content:
    if block.type == "text":
        print(block.text)
```

You'll notice that it has no `thinking` argument. The request is valid that way, but don't read the absence as "thinking off." On Claude Sonnet 4.5, and likewise on Sonnet 4.6, Sonnet 4 and Haiku 4.5, an omitted `thinking` field meant no thinking. Claude Sonnet 5.6 thinks on the same request and returns no error to tell you that the behavior changed.

If you prefer to be explicit, write `thinking={"type": "adaptive"}`. Adaptive thinking lets the model determine when and how much to think, and it's the sole mode that Claude Sonnet 5.6 accepts. You can't disable it, and you can't give it a token budget.

The template also has no sampling parameters. When you copy arguments from our older calls, leave behind `temperature`, `top_p` and `top_k`, since any of the three can make Claude Sonnet 5.6 answer with a 400 error.

Keep the last four lines as well. They report the stop reason and print a content block only when its type is `"text"`.